`low` effort on Claude Opus 4.7 is efficient but best for short, scoped tasks, and it should be paired with explicit checklists when a task has multiple sections. Effort (`output_config.effort` in the Messages API) controls how many tokens the model spends. Claude Opus 4.7 respects these levels more strictly than Claude Opus 4.6, especially at `low` and `medium`. At lower levels it scopes its work to what was asked and does not go beyond the request.